**Traffic that srt does not vet by resolved address**

When another proxy resolves the hostname, that proxy is responsible for address policy. In Anthropic Sandbox Runtime (srt) this happens with `mitmProxy` and with `parentProxy`, even a parent taken from `HTTP_PROXY` or `HTTPS_PROXY` in srt's own environment. A second case arises on macOS, where `allowLocalBinding` lets a sandboxed process reach loopback ports directly, with no proxy involved. Neither kind of connection goes through the resolved-address check, which governs only what srt's proxy dials.